Workspaces can be added to a Claude Console organization beyond the default workspace that every such organization has. Typical arrangements are one workspace for each team or one for each environment. A workspace that an organization adds can carry its own members, its own spend limits, and its own rate limits. Workspaces are also the place to start when setting up a Claude Console organization by hand.